**When GitHub writes can run without a prompt in Claude Desktop**

A pull request can be merged or a repository deleted with no approval prompt, since `merge_pull_request`, `delete_repository`, and the other write tools of the local GitHub connector can be called unprompted in one kind of task. This applies from Claude Desktop 19.39161.1 onward, in deployments on third-party inference, so an admin who needs the prompt preserved has to configure that ahead of the device update. The tasks concerned are those running in Auto mode.